**The PayPal Connector for Claude: An Overview**

Among the listings in the Claude marketplace is a connector named PayPal, which carries the tagline "Access PayPal payments platform." The listing offers an "Add to Claude" link. The connector is the PayPal MCP server, a server whose purpose is to enable AI agents to interact with the PayPal platform through a set of named tools.

The listing describes PayPal itself as a global online payments system. In that description, PayPal supports online money transfers and acts as an electronic alternative to traditional paper methods such as checks and money orders.

On the server's reach, the listing says that AI assistants can use it to programmatically access and manage three things: PayPal account information, transaction details and payment processing. It names a fourth area with a qualifier, stating that the server may extend to "potentially other financial services offered by PayPal." That wording presents the further services as a possibility and does not identify them.

The listing names 24 tools for the server, and they fall into eight subject areas:

| Area | Number of tools listed |
|---|---|
| Invoices | 7 |
| Products | 3 |
| Disputes | 3 |
| Orders | 3 |
| Subscriptions | 3 |
| Refunds | 2 |
| Shipment tracking | 2 |
| Transactions | 1 |

Invoicing is the largest group, with more than twice as many tools as any other area, while transactions have a single tool.